**Experienced Java dev, new to this SDK:** What's the idiomatic starting object for tweaking OpenTelemetry settings on an Anthropic client without throwing away what `fromEnv()` already loaded?

**Answer:** Begin with `OpenTelemetryOptions.fromEnv()`. In the Anthropic Java SDK, that call returns the tracing options that `fromEnv()` read. Call `toBuilder()` on the result, change only the fields you care about, build it, and pass it to the client builder's `.openTelemetry(...)`.

```java
var envOptions = OpenTelemetryOptions.fromEnv();
var client = AnthropicOkHttpClient.builder()
    .fromEnv()
    .openTelemetry(envOptions.toBuilder()
        .tracerProvider(tracerProvider)
        .build())
    .build();
```

This example changes the tracer provider and keeps the other options from `envOptions`. The class to import is `com.anthropic.core.opentelemetry.OpenTelemetryOptions`.